The Abacum plugin for Claude includes two skill tools, `abacum_list_skills` and `abacum_load_skill`. They appear on the plugin's Claude marketplace page among 24 tools in total, each of which starts with the prefix `abacum_`. The plugin itself lets users ask Claude about their business and get answers straight from their data in Abacum, a business planning platform.